**Any evidence that built-in citations choose more relevant passages?**

*My manager wants a reason to switch from our prompt that asks Claude for supporting quotes. Formatting aside, are the quotes themselves better?*

Anthropic's evaluations say they are. In those evaluations, the Claude API citations feature is significantly more likely to cite the most relevant quotes from documents than purely prompt-based approaches, meaning setups that rely only on instructions asking Claude to cite sources.

This finding concerns quote quality, and it is separate from two other advantages. Citations are guaranteed to contain valid pointers to your documents, and the `cited_text` field holding the quoted passage does not count toward output tokens, which might save cost compared with prompted direct quotes.